**Microsoft 365 connector: your permissions apply**

The Microsoft 365 connector limits Claude to data that you can already see in Microsoft 365. Your existing permissions set the boundary. If you don't have access to a SharePoint site, Claude can't reach it, and the same holds for a private Teams channel where you aren't a member. SharePoint and Teams are available through the connector only with a work or school account.